**Q: Our backend rewrites the system prompt every turn with a fresh timestamp and tidies up old messages. Safe on Claude Sonnet 5.6?**

Not if you send thinking blocks back. When a Messages API application returns thinking blocks to Claude Sonnet 5.6, it has to keep the earlier turns, the system prompt, and the tools unchanged. Both habits that you describe break that rule: the timestamp alters the system prompt, and the tidying alters earlier turns.

The migration itself can raise the same issue. If you come from Claude Sonnet 5.5 or Claude Haiku 5.5 and a migration step changes your system prompt or tools, apply that change in new conversations. For example, ship a revised prompt to chats that start after the release, and leave ongoing chats on the prompt that they began with.